Sending easy turns from Claude Opus 5.6 down to Claude Sonnet 5.6 discards the Opus reasoning on those requests, while the reverse handoff keeps the Sonnet reasoning. Apart from that reverse handoff, no other model reads thinking blocks from either 5.6 model, so each remaining move away is what preserved thinking calls a downgrade. Moving onto them is easier: both accept blocks from Claude Opus 5, Claude Opus 5.5, Claude Sonnet 5.5, Claude Haiku 5.5 and older Opus, Sonnet and Haiku models, and Claude Opus 5.6 alone also accepts blocks from Claude Fable 5.2 and Claude Mythos 5.2.